**STDIO-based MCP servers and stdout**

A STDIO-based Model Context Protocol (MCP) server must never write to stdout, the standard output stream. Writing there corrupts the JSON-RPC messages and breaks the server. Python developers need to watch for `print()` in particular: it writes to stdout by default, so it should be kept out of a STDIO server entirely. The rule is specific to STDIO servers, and HTTP-based MCP servers can log to standard output.

```python
# Bad in a STDIO MCP server
print("Processing request")
```